An auction site's lot-description function finishes in seconds, so its developer asked for Claude API credentials that last 30 seconds and labeled the configuration `Lot_Writer`. Neither value is allowed.

Workload Identity Federation, which mints short-lived Anthropic tokens in exchange for an identity provider's JWT, puts fixed limits on its resource fields. The `name` of an issuer, a federation rule or a service account must match `^[a-z0-9-]+$` and be 1 to 255 characters long, which rules out capitals and underscores. `token_lifetime_seconds` must be an integer from `60` to `86400` (1 minute to 24 hours) and defaults to `3600`. Anthropic rejects an out-of-range value at request time.

The closest valid settings for this function are:

```json
{
  "name": "lot-writer",
  "token_lifetime_seconds": 60
}
```